**I heard the speaker at the "Back to Individual Contributor (IC)" guest lecture on claude.com is someone leaving management for the first time. Is that right?**

No, it was not his first switch. The speaker is Ryan Law, Senior Principal Software Engineer at Grab. He moved from Head of Engineering at Grab back to an individual contributor (IC) role, meaning an engineering role without a team to manage. The webinar's listing says this was not the first time he had crossed between the manager and IC tracks, and it describes him as someone who has switched more than once. The lecture was scheduled for December 17, 2026.